The per-image width and height limit on the Claude API tightens when a request carries more than 20 images. Long computer use sessions can reach that count, since screenshots build up in the history. A screenshot of 1920x1080 or smaller satisfies the tighter limit. One that exceeds it should be resized by the application, and the resize belongs before the image is sent for the first time.